**When Docker refuses permission during a Nextflow setup**

If Docker reports "permission denied" while Nextflow is being set up, the remedy is membership in the `docker` group. Running `sudo usermod -aG docker $USER` adds the current user to that group, and the step after it is to log out and log back in. This remedy is listed under common issues in the installation guide of the nextflow-development skill, which Anthropic includes in its bio-research plugin on GitHub (anthropics/knowledge-work-plugins).